The MCP Scientific Computing Interest Group gathers use cases from research and industry practitioners. It does this to understand whether the Model Context Protocol (MCP) has gaps for scientific and engineering work that would warrant developing an extension or improving the protocol itself. Such findings may lead to the formation of working groups, though the charter describes that as a possible outcome and does not promise it.